**Running Claude Code from CI, a script, or a pipe**

Automation needs Claude Code to handle one prompt and then quit, with no interactive prompt waiting for input. The `--print` flag, or its short form `-p`, does this. Such a run is kept as a session you can resume, so add `--no-session-persistence` if it should not be saved:

```bash
claude --print --no-session-persistence "Explain the failing test"
```

This is non-interactive mode, which used to be named headless mode. For the equivalent in Python or TypeScript, use the Agent SDK.